To find out when weekly usage refills on Claude Max, open Settings > Usage, which shows the next reset time. That moment is an assigned day and time tied to the account. Starting work earlier or later in the week does not shift it, and neither does the date the subscription started. Every cycle of the Max weekly limit comes with the whole weekly allowance.